Session Resources, Files, Skills and Memories form the delete-only group of resources used with Managed Agents (beta): each has `delete` and no `archive` method. Python and TypeScript examples include `client.beta.sessions.resources.delete` and `client.beta.memory_stores.memories.delete`. The Files and Skills APIs are out of beta and need no beta header. Memory Versions are more restricted, with neither `delete` nor `archive`; their only such operation is `client.beta.memory_stores.memory_versions.redact`.